No HTML is to be written for a generative art viewer until Claude has read the template file. The file is `templates/viewer.html`, the tool named for reading it is the Read tool, and the instruction is to treat its contents as the literal starting point rather than as something to draw inspiration from. This requirement is labeled critical and opens the p5.js implementation phase as Step 0 of the algorithmic-art skill, which Anthropic publishes in its anthropics/skills repository on GitHub.